**The `created_at` field of a PluginVersion**

`created_at` is a string field on the PluginVersion object, which the Claude API's Create Plugin Version endpoint (`POST /v1/organizations/plugins/{plugin_id}/versions`) returns after new Plugin files are uploaded. Its value is an RFC 3339 timestamp, as in this sample response line:

```json
"created_at": "2026-03-14T09:26:53.589793Z"
```

The endpoint belongs to the Plugins API, which is available to Claude Enterprise organizations only and not to Claude Platform (Claude Console) organizations or organizations with HIPAA readiness enabled.